**Can enrollment run in parallel with Anthropic's storage checks?**
*To save time on our Enterprise Frontier Safeguards rollout on Google Cloud, I'd like to enroll the project while the buckets are still being verified.*

Finish storage first. For a platform serving Claude models from a Google Cloud project, turning on Enterprise Frontier Safeguards (EFS, in beta, which Google Cloud calls Preview) comes after storage is active. Retrieve the data controls settings until every bucket and key you saved shows the status `active`.

After that, two tasks remain, in this order. Confirm that Google's data retention and data sharing settings are off for Claude models in every linked project; new projects start with both off, and Cyber Verification Program users ask their account team before changing either. Then enroll the project that calls Claude, with Anthropic first and Google second.